**Q: I'm turning an existing Python project into a plugin for the Claude plugin directory. It has a `requirements.txt`, a `Dockerfile`, and a busy `pyproject.toml`. What has to go for lockfile pinning?**

When an organization with Verified status pins Python packages by starting the server with `uv run` and committing `uv.lock`, three cleanups are needed.

First, keep these out of `pyproject.toml`: the `[build-system]` table, `[tool]` tables, the `dynamic` field, and any URL or path dependencies.

Second, leave the `# /// script` block out of the script that you run.

Third, remove other package files. Your `requirements.txt` and `Dockerfile` both have to go, and so do files such as `.python-version`, `.venv`, and `setup.py`. The `uv.lock` you keep must have a wheel from PyPI for each package.